**Finding out which key queried the Compliance API**

*Several teams hold keys to our Claude compliance data. How can I see who used which one, and when?*

Most calls to the Claude Compliance API emit an activity of type `compliance_api_accessed` into the Activity Feed. Ingest these along with the other types so that your SIEM (security information and event management system) records who queried compliance data and when.

Narrow a request to `GET /v1/compliance/activities` with this parameter:

```text
activity_types[]=compliance_api_accessed
```

The attribution step happens in your client. For each returned activity whose `actor.type` is `api_actor`, read `actor.api_key_id`. That value ties the access to a specific Compliance Access Key or Admin API key. Coverage is not total, since some calls leave no activity.